One shared config file drives three models in a real-estate listing platform: Claude Haiku 4.5 tags photo captions, Claude Opus 4.5 writes neighborhood reports, and Claude Sonnet 4.6 answers buyer questions. The developer plans a single edit that drops the fixed reasoning allowance everywhere.

The edit has to be made per model. Claude Haiku 4.5 and Claude Opus 4.5 have only extended thinking, the mode with a fixed budget, so their requests keep a setting like `thinking={"type": "enabled", "budget_tokens": 10000}` until the app moves to a model that has adaptive thinking. Only the Claude Sonnet 4.6 calls should change now, to `thinking={"type": "adaptive"}` with `output_config.effort` setting the depth, as extended thinking is deprecated on that model.

The report writer needs a model change as well. Claude Opus 4.5 is itself deprecated, and Anthropic's model deprecations page gives its retirement date and replacement.